`default_config` and `configs` are two fields of an `agent_toolset_20260401` entry, the built-in toolset in Claude Managed Agents (beta `managed-agents-2026-04-01`). The first is an object containing the default settings for the toolset's tools. The second is an array whose items each pick out one tool by `name` and carry settings for that tool.

```json
{
  "type": "agent_toolset_20260401",
  "default_config": { "enabled": true },
  "configs": [
    { "name": "bash", "enabled": false }
  ]
}
```